A `max_tokens` of 64,000 or more together with a streamed response is the guidance for one specific setup on the Claude Messages API. The general minimum for Claude Opus 5.6 under threshold compaction, the beta that automatically summarizes older context, is 16,000. The higher figure and streaming apply when that model runs at the `xhigh` or `max` effort level.